**Q: My hand-written test class for anthropic-sdk-ruby changes environment variables and stubs HTTP. What setup does it need so it doesn't interfere with other tests?**

The SDK's `test_helper.rb` turns on `parallelize_me!` and `prove_it!`, so every test must assert something and classes run in parallel unless they `extend Minitest::Serial`. Hand-written classes that touch `ENV`, WebMock or other process state do extend it. They also `include WebMock::API`, call `enable!` in `before_all` and `disable!` in `after_all`, and call `reset!` in `teardown`. Restore any `ENV` value you change. The CLAUDE.md guide calls the few classes marked `i_suck_and_my_tests_are_order_dependent!` debt, not precedent.